The `k12-lesson-plan-creation` skill from Anthropic handles a new lesson with differentiated, tiered or leveled materials as "ONE planning request." It produces those materials inside the lesson package itself, together with the plan and the observation template. Its description says not to also invoke `k12-lesson-differentiation`, the separate skill that adapts an existing lesson into tiered versions.